**A name copied from the address bar**

While prototyping a drone survey tool, a developer attached a map-tile server to Claude through the MCP connector and, lacking a better idea, named it `localhost:8080`. After the switch from Claude Sonnet 5.5 to Claude Sonnet 5.6, requests come back with a 400 error.

The colon is the cause. Claude Sonnet 5.6 rejects some MCP server names that Claude Sonnet 5.5 accepts, and `localhost:8080` fails because it contains that character. A name such as `map-tiles` or `survey_db` solves the problem, since short names made of ASCII letters, digits, hyphens, and underscores need no change.

The project has another server called `flight logs`, with a space. It falls outside the safe pattern, so the developer tests it against Claude Sonnet 5.6 and renames it if the API rejects it.